**My timings don't match the seconds in the latency cookbook's sweep.jsonl. How were those measured?**

A difference is expected. For the desk_agent eval in the Claude Cookbooks, the seconds in `results/sweep.jsonl` start from the service's own timing of each request, subtract the time spent waiting on a step that only the authors' test harness adds, and add a fixed 0.13 seconds per call to stand for the network. Your client's timings will differ by your network. The file has a line for each counted attempt, giving the setting (`caching` is always `"on"`), the task, token and seconds totals, and for each model call its seconds, output and thinking tokens, and `call_first_token_secs`, the time to first token with thinking included.